A nurse educator has moved to a new clinic that runs on RingCentral Team Chat. She needs to find the groups related to staff training, get into the right ones, exit one she entered by mistake, and sort out who belongs in a training group.

The RingCentral Chat plugin for Claude covers these jobs under a feature that its listing calls "Smart Team Discovery & Management." From Claude, she can search for relevant teams, join or leave teams, and manage team members. One condition applies: the listing marks this as subject to user permissions. What she can change, such as the membership of the training group, depends on the permissions she has as a user. She would search for training-related teams, join the ones that fit, and leave the wrong one. The plugin is currently in Beta.